Before building a Zoom video application in C++ on Linux, check the machine against four minimums and one warning. It should run Ubuntu 20.04+, Debian 11+ or a compatible OS, on x64 (recommended) or ARM64 hardware, with GCC 9+ or Clang 10+ and CMake 3.14 or later. The warning is to leave system Qt5 uninstalled, since the SDK ships with its own Qt5. These are the prerequisites for the Zoom Video SDK for Linux given in the Zoom plugin's `video-sdk/linux` skill in anthropics/knowledge-work-plugins.